A command-line contract search tool streams from `claude-opus-5-6`, goes quiet for several seconds before a lookup, and trips the developer's short "stalled" warning. A moment later a note arrives.

That pause is normal before a progress update, the note Claude Opus 5.6 writes between tool calls. An update streams as `thinking_delta` events and then a `signature_delta`, all before the tool call's block opens. With `display: "updates"` and the `thinking-display-updates-2026-08-18` beta, the block starts empty, so the tool treats it as an update once one of its deltas has text:

```sse
event: content_block_delta
data: {"type":"content_block_delta","index":1,"delta":{"type":"thinking_delta","thinking":"Found the renewal clause. Checking the amendment next."}}

event: content_block_delta
data: {"type":"content_block_delta","index":1,"delta":{"type":"signature_delta","signature":"Es8CCkYICxIM..."}}
```

The stall warning should tolerate several seconds of silence.